**Is there any provenance marking on audio or video that Claude outputs from code execution, or is that only an image thing?**

It covers all three media kinds. On the Claude API, supported image, video and audio files that Claude produces with the code execution tool carry signed C2PA Content Credentials when you download them through the Files API. Files created by skills are included.

Two conditions limit the claim. The behavior is stated for the Claude API, and it applies to supported files of those media types, so avoid promising a credential on every output Claude generates. The credential arrives with the downloaded file, and it is signed and can be verified.